**`issuer_url` for an Okta federation issuer**

`issuer_url` identifies the Okta authorization server in a federation issuer, the resource that registers an identity provider for Workload Identity Federation with the Claude API. It must contain the `/oauth2/<auth-server-id>` path of a custom authorization server. The Okta org authorization server cannot be used. A mismatch in this field is the most frequent Okta-side reason that an exchange fails.

```json
{
  "name": "okta-prod",
  "issuer_url": "https://acme.okta.com/oauth2/aus1a2b3c4d5e6f7g8h9",
  "jwks": { "type": "discovery" }
}
```